**Q: Writing unit tests for the bounds check on memory inserts. For a five-line file, which line numbers pass and which fail?**

Values 0 through 5 pass, while -1 and 6 fail. For the `insert` command of the Claude API memory tool (`memory_20250818`), `insert_line` must fall between 0 and the number of lines in the file, inclusive. Text lands after the given line, so 0 is the beginning of the file and 5 is the end.

Your client-side handler's recommended error for anything outside that range is:

```text
Error: Invalid `insert_line` parameter: {insert_line}. It should be within the range of lines of the file: [0, {n_lines}]
```

With `insert_line` of 6 on your test file, the message ends in `[0, 5]`. Return it in a `tool_result` block with `is_error` set to `true`.